**Browser sign-in tabs keep opening with AWS SSO**

Repeated browser sign-in tabs while Claude Code connects to Amazon Bedrock through AWS SSO have a two-part fix. One part is to log in yourself ahead of time: run `aws sso login --profile=your-profile-name` in the shell, using your own AWS profile name, and only afterward launch Claude Code. The other part is to take out the setting that triggers the new tabs. Open your Claude Code settings file and delete `awsAuthRefresh`.